A supervising attorney at a legal aid clinic worries that a drafted AI policy will read as though it were written for a corporate legal department. The policy-starter skill, part of the ai-governance-legal plugin in Anthropic's claude-for-legal repository, has Claude ask for two more inputs after the user picks the policy's sections and before drafting starts.

The first is the audience: all staff, the legal team only, attorneys plus staff, or a client-facing version also needed. That answer drives the tone and the glossary. The second is the deployment context: a law firm, in-house legal at a company (with the further question of whether the policy covers legal or is company-wide), a legal aid organization or clinic, or government. That answer drives which model policies Claude searches. The attorney would answer legal aid or clinic, and name who will read the policy.